**Q: How do I limit the damage if my agent gets bad instructions?**

Anthropic's webinar "How Anthropic secures its agents" frames this as containing the blast radius, meaning limiting how much an agent is able to do. It recommends three measures: sandboxes, egress allowlists (lists of the outbound destinations an agent may reach), and single-purpose agent identities. The goal, in Anthropic's words, is "to limit what an agent can do, whatever it's told." These controls constrain the agent's reach regardless of the instructions it receives, which fits Anthropic's starting assumption that any single layer of protection can fail.